**What's `ClusterSPIFFEID`? Saw it in a coworker's manifests for our Claude API service.**

`ClusterSPIFFEID` is a custom resource for declaring SPIRE registration entries. A registration entry maps a workload's runtime selectors to a SPIFFE ID (its identity URI), and every workload that reaches the Claude API through Workload Identity Federation with SPIRE needs one. The direct route is calling `spire-server entry create`. Your coworker chose the declarative route instead, describing the entry as a resource in the cluster. This option depends on spire-controller-manager, so it is available on clusters that run that component. The workload's SPIFFE ID then goes into the Anthropic federation rule's `subject_prefix`.